Switching off web fetching in Claude Code became a matter of one environment variable with version 2.1.285, dated September 29, 2026. Someone who wants Claude to work without the WebFetch tool, which retrieves web content, can disable that tool from the environment that Claude Code runs in. The variable that release introduced for the purpose is `CLAUDE_CODE_DISABLE_WEB_FETCH`.